Picture running an `ant` CLI command with `ANTHROPIC_AUTH_TOKEN` set to a linked customer's access token, on a machine where an API key is still exported. The CLI sends the key rather than the token, and Anthropic can charge you instead of the customer. An SDK client that gets its token from that same variable behaves the same way. The fix in Claude Platform Linked billing (beta) is to unset `ANTHROPIC_API_KEY` wherever customer tokens are used.